Pulling the words out of a Claude response in Python is a filter-then-read job. The Anthropic Python SDK returns a message from `client.messages.create(...)` whose output is split into content blocks, so the program keeps those blocks whose `type` equals `"text"` and takes their `text` attribute. The place to find the blocks is `message.content`.

```python
from anthropic import Anthropic

client = Anthropic()

message = client.messages.create(
    max_tokens=1024,
    messages=[{"role": "user", "content": "Define recursion in one sentence."}],
    model="claude-opus-5-6",
)

texts = [block.text for block in message.content if block.type == "text"]
print("".join(texts))
```